**`SimpleDirectoryReader` and `city_docs` in the multi-document agents recipe**

`SimpleDirectoryReader` loads the documents in the Claude Cookbook recipe "Multi-document agents" (Python and LlamaIndex, published March 2, 2024). The recipe first downloads the Wikipedia pages for five cities through the Wikipedia API and saves each as `data/{title}.txt`. The reader then loads each file separately into the `city_docs` dictionary:

```python
from llama_index.core import SimpleDirectoryReader

wiki_titles = ["Toronto", "Seattle", "Chicago", "Boston", "Houston"]
city_docs = {}
for wiki_title in wiki_titles:
    city_docs[wiki_title] = SimpleDirectoryReader(
        input_files=[f"data/{wiki_title}.txt"]
    ).load_data()
```